**Where can I edit a Claude artifact?**

*New here. Claude made me a slide deck, which it calls an artifact, and I want to change some wording myself. Which app should I be in for that?*

Use Claude on the web or Claude Desktop, which are the two places for editing an artifact. When you open the artifact from your conversation, it appears in a panel beside the chat, with a header of buttons at the top and the artifact below it. The same answer holds whether you're working on a deck in Claude Slides, a doc in Claude Docs, or a design in Claude Design: edit it in Claude on the web or in Claude Desktop.